Olu's quarterly export of Claude API usage for a nonprofit stops after the first week. His workaround is to compute a new start date by hand and run the script again.

The legacy endpoint he uses, `GET /v1/organizations/usage_report/messages`, is paginated. The response field `has_more` indicates whether further results exist, and `next_page` holds an opaque cursor, a token to pass back as received. When `has_more` is false, `next_page` is `null`. To continue, he sends the cursor as the `page` query parameter:

```bash
curl -G https://api.anthropic.com/v1/organizations/usage_report/messages \
    -H 'anthropic-version: 2026-10-21' \
    -H "Authorization: Bearer $ANTHROPIC_API_KEY" \
    -d 'starting_at=2025-08-01T00:00:00Z' \
    -d 'page=page_MjAyNS0wNS0xNFQwMDowMDowMFo='
```

The `page` value shown is a sample; his script uses the one from its previous response and repeats until `has_more` is false. New integrations should use `GET /v1/organizations/analytics/usage`.